**Q: Is the ICD-10 connector in Claude only for medical coders? I'm a data analyst and wondering if it's meant for me at all.**

Analysts are among its intended users. Claude's ICD-10 connector, which gives access to 2026 ICD-10-CM diagnosis and ICD-10-PCS procedure codes, is meant for six groups:

- medical coders and health information management professionals
- revenue cycle management teams and billing specialists
- Clinical Documentation Improvement (CDI) specialists
- healthcare IT and EHR integration teams
- medical auditors and compliance officers
- healthcare data analysts and population health teams

For your group, the uses include analyzing disease prevalence and treatment patterns with standardized codes, tracking diagnosis trends across patient populations, conducting outcomes research with procedure codes, and supporting quality reporting and value-based care initiatives.